To be safe, an office administrator named Bea set very tight limits on what each team could spend on Claude. Now people tell her they get stopped partway through their work, and usage across the company has gone flat.

In a Claude Enterprise rollout, spend caps should be sized to typical usage. Caps at that level keep members working instead of paused, so adoption isn't throttled. Bea looks at what each group normally uses and resets its group cap to fit.

Her manager asks what happens if costs then rise. The answer is the monthly review of spend caps and requests. When spend climbs, that review should move the settings, not just the caps. Bea puts the monthly meeting on the calendar and lists the deployment's settings on its agenda next to the cap amounts.